**Bus-factor question: what happens to MCP if a Lead Maintainer leaves, or all of them do?**

The Model Context Protocol (MCP) project has a succession rule for both cases. Succession begins on the departing Lead Maintainer's written notice. If they cannot give notice, it begins when the remaining Lead Maintainers or the Core Maintainers determine that the person is unable to continue serving.

While at least one Lead Maintainer remains, those remaining appoint the successor, by majority vote if there is more than one, and they keep governing until the appointment. If none remain, the Core Maintainers appoint a successor by majority vote within 30 days. Until the new Lead Maintainer is appointed, the project operates by two-thirds vote of Core Maintainers.